`resource_details` is the object in an Access Transparency `anthropic_access` activity, read from the Compliance API Activity Feed, that describes what Anthropic personnel accessed. Its `type` enum is currently only `message` and is extensible for future resource types. Its `id`, a string or null, identifies the content. Its `parent` is meant for the content's parent, such as the conversation ID containing a message, but is currently `null` or omitted until resources with parents are supported.

```json
{ "type": "message", "id": "msg_1234ABCD" }
```